**Q: Can IT restrict which services Claude Code talks to, say only Anthropic and Amazon Bedrock? What if someone switches partway through a session?**

The managed setting `allowedProviders` does this in Claude Code v2.1.285 or later. It lists the services through which a machine may reach Claude:

```json
{
  "allowedProviders": ["anthropic", "bedrock"]
}
```

Claude Code checks the list at startup, at login, and the next time a session contacts the API. That last check means a mid-session switch to an unlisted provider gets refused as well. The refusal message tells the developer what selected the provider and which steps let them continue. By default the key is unset, and every provider is usable.